# True or false: four claims about Managed Agents webhooks

Test your understanding of the webhooks that Claude Managed Agents sends to an HTTPS endpoint.

**1. "After registration, my endpoint hears about every state change."**

False. An endpoint subscribes by `data.type`, the field that names the kind of event, and it receives nothing outside its subscriptions. An endpoint subscribed only to `session.status_idled` will not be sent `vault_credential.refresh_failed`.

**2. "The payload contains the full session, so no API call is needed."**

False. Payloads are thin, limited to the event type and resource IDs. To learn the current state, the handler fetches the resource on receipt. In the Anthropic Python SDK, a session is fetched with `client.beta.sessions.retrieve(data.session_id)`, where `data` is `event.data`.

**3. "A delivery I captured an hour ago will fail if I pass it to `unwrap()` now."**

True. `client.beta.webhooks.unwrap()` does three jobs: it verifies the signature, it rejects any payload more than about 5 minutes old, and it returns the parsed event. An hour-old capture is well past the age limit. Rely on this method instead of writing verification by hand; for languages other than Python, look up the `beta.webhooks.unwrap` binding.

**4. "My handler for GitHub pushes, which calls `sessions.create()`, must follow Anthropic's webhook format."**

False. Managed Agents webhooks flow from Anthropic to you and report on session and vault state. A third-party webhook that triggers a session flows from that third party to you. Its handler is ordinary application code, with no Anthropic-specific wire format involved.